**Q: I'm rotating the Google client secret for Claude for M365 on Vertex AI. Our bootstrap endpoint will push the new one automatically, so I can kill the old one right away?**

Hold off. A bootstrap endpoint, your service that returns per-user configuration, passes a new `gateway_token` to connected users, but it does not update a Vertex AI connection. Rotate in this sequence:

1. Keep the old `google_client_secret` enabled and return the new one from the endpoint.
2. Tell Vertex AI users that logging out deletes saved Claude for Outlook conversations and writing style.
3. Ask them to log out and sign in again.
4. Disable the old secret.

Any user who still holds the old secret is logged out by the add-in when Google refuses it.